**Troubleshooting: a Managed Agents session went idle and `user.message` returns 400**

*Symptom.* Your webhook endpoint for Claude Managed Agents receives `session.status_idled`. Your application assumes the agent wants more input, sends a `user.message` event, and gets a 400.

*Likely cause.* `session.status_idled` has more than one meaning. It fires when the agent needs a tool approval, a custom tool result or the next message, and it also fires when the session has paused at its session budget. A session paused at its budget rejects further `user.message` events with a 400.

*Diagnosis.* The webhook payload cannot settle the question, since it carries just the event type and IDs. Retrieving the session will not give you a stop reason either, as the session object has no `stop_reason` field. List the session's events, find the most recent `session.status_idle` event, and read `stop_reason` there. The spellings differ: `session.status_idled` is the webhook type, and `session.status_idle` is the session event type. A value of `budget_reached` confirms the budget pause.

*Fix.* Change the budget or remove it. Nothing else resumes the session, so resending the message will keep failing.

*Prevention.* Subscribe the endpoint to `session.budget_reached`, which reports directly that the session hit its budget and paused. It fires at most once for each budget value.

*A related symptom.* If a session that uses async tools is waiting on you and no `session.status_idled` ever arrived, that can happen: the webhook might not fire for such a call.